**I was told an MCP tunnel is the only way for a Claude Managed Agents session to use an MCP server on a private network. Still the case with a self-hosted sandbox?**

Not with self-hosted sandboxes, which are in beta. The worker, the process on your infrastructure that runs the agent's tool calls, can serve your own custom tools, and those can include tools from an MCP server inside your network. Wrap the MCP server as custom tools that the worker serves, and you skip the tunnel.

Tunnels remain an option. An MCP tunnel controls how Anthropic reaches MCP servers in your network, while self-hosting controls where the agent's code runs, and the two are independent. A self-hosted session can use tunneled or public MCP servers. Tool inputs and outputs still flow to Managed Agents on Anthropic's side.